**I set a default model on a custom role in Claude Enterprise, but one of our Admins isn't getting it. Is this a bug?**

That's expected behavior. On Claude Enterprise plans, custom roles only affect members whose role is set to "Custom." Anyone with the User, Admin, or Owner role gets their default model from the organization setting, which is managed in Organization settings > Models, and not from a custom role.

Check the member's role first. An Admin follows the organization default regardless of what the custom role specifies. For members whose role is "Custom" and who are assigned to the role you edited, the role's default model takes precedence over the organization default.